Olu marks internal fields with a leading underscore out of habit. In a Model Context Protocol (MCP) server for a library catalog, he wrote the metadata key `com.example/_shelf_`, and he wonders whether the specification permits it.

It does not. A key in MCP's `_meta` field, where clients and servers attach additional metadata, has an optional prefix and then a name. Unless the name is empty, it MUST start and end with an alphanumeric character, meaning `[a-z0-9A-Z]`. Hyphens, underscores and dots are permitted only in the interior, alongside alphanumeric characters.

```text
com.example/_shelf_      invalid: underscore at both ends
com.example/shelf.       invalid: ends with a dot
com.example/shelf_id     valid
com.example/2nd-floor    valid
com.example/shelf.v2     valid
```

Olu renames his key to `com.example/shelf_id`. A digit is an acceptable first character for a name, as `2nd-floor` shows.